Picking a backup was guesswork for the builder of a crime-novel research assistant. Whenever Claude declined a request, she resent it to whichever other model ID came to mind, and she had no list to check her choice against.

Claude Platform calls the backup a fallback model: a model that takes over a request that another model refused. Anthropic's "Fallback models" reference answers the two questions she faces. The first is which models can take over a refused request. The second is what to change in the request when one of them does.

She should read it before hard-coding a model ID, then apply its request changes to her retry. Speed is one setting that the choice affects. In server-side fallback with `fallbacks: "default"`, no entry can set `speed`, so controlling it means naming the models. An entry with `"fast"` on a model with no fast mode makes the whole request return a 400 error.